**Installed, but the shell cannot find the program**

Halfway through a coding bootcamp, Priya installs Claude Code on her laptop. The installer completes, she types `claude`, and the shell replies `command not found`. A classmate on Windows gets a message that `claude` is `not recognized`. Both are ready to run the installer again.

For these two errors, the fix in Claude Code's setup is to verify the PATH, the list of places where the shell looks for commands. Priya should also make sure that she is testing the right way: after the native installer finishes, the check belongs in a new terminal window.

```bash
claude --version
```

When the installation works, this command prints a version number followed by `(Claude Code)`. Other errors, such as a `403`, are separate cases with their own fixes.